**Q: I'm new to this. Where do I tell PR Steward which bots it may work for, and do I paste the login as GitHub shows it, like `renovate[bot]`?**

You list bots for Claude Code's PR Steward in `.claude/skills/steward/SKILL.md` on the default branch of a github.com repository. Create the file if it's missing, then put a `steward:` block in its front matter, the settings between the `---` lines. The front matter has to begin on the file's first line. When the file already has front matter, add only the block:

```yaml
steward:
  bot_authors: ["bot:renovate"]
```

Don't paste the login unchanged. Each `bot_authors` entry is `bot:` followed by the login with `[bot]` removed, so `renovate[bot]` becomes `"bot:renovate"`. Never include `claude[bot]`, or PR Steward rejects the entire list.